Lena is puzzled. She put a tool on her allowed list, yet Claude Code still stops for her approval whenever she adjusts one of her recurring cloud jobs from the terminal.

Those jobs are Claude Code cloud scheduled tasks (research preview; Pro, Max, Ultra, Team and Enterprise plans), which she manages with `/schedule`. The tool behind that command is `RemoteTrigger`. In an interactive session in Manual mode, a permission prompt appears before Claude saves, changes or runs a scheduled task, and it appears even when the allow rules include `RemoteTrigger`. Her rule therefore doesn't remove it.

Switching the session to auto mode stops these prompts. The trade-off is that a classifier model, instead of Lena, then allows or blocks most actions. If she wants to keep approving actions herself, she stays in Manual mode and answers the prompts.